**Why some turns begin with no echoed identifier**

Frames can arrive in a TypeScript Agent SDK application with nothing tying them to a sent message. One cause is a turn opened by a prompt that Claude Code wrote on its own, other than the prompt that continues an interrupted turn. No message of yours is being answered, so there is no `uuid` to repeat. Should Claude Code pick up your regular (non-synthetic) message between tool calls, the rest of the turn answers it, and from Agent SDK v0.3.265 its identifier appears in `user_message_uuid`. Older releases stay silent even after that pickup.